A single page is the required length for the pre-earnings document that Claude hands to an analyst under this workflow. On it go a trading setup (recent stock performance and the move implied by options), a checklist of catalysts, a table of bull, base and bear scenarios, key metrics ordered by importance, a consensus estimates table, and the company, quarter and earnings date. That page is the Step 5 output of earnings-preview, a skill in the earnings-reviewer plugin of Anthropic's anthropics/financial-services repository.